Once a Claude Managed Agents session starts with persistent memory attached, the agent has already been told what each store is called, where it is mounted, whether access is `"read_write"` or `"read_only"`, and what session-specific `instructions` came with it. No extra prompt text from the developer is needed to announce this. The information arrives as a brief per-mount description that the platform injects into the system prompt for every attached memory store (public beta, text files kept across sessions).